A public library consortium uses a coding agent to modernize its catalog software. Claude Fable 5.1 is the lead agent, the one that owns the task and hands pieces to helper agents called subagents. The harness, the program that runs the agent loop, freezes the lead every time it delegates and resumes only when that helper finishes.

That forced halt is the mistake to remove. On coding tasks, letting the Claude Fable 5.1 lead continue while subagents run lowers average time to completion, with similar quality, token usage, and cost. The developer should make the tool that starts a subagent return immediately, deliver each finished result to the lead in a later `user` message, and add a separate tool the lead can call to wait. Claude Fable 5.1 still often waits, so the savings come from the runs where it moves on to other work.